A host that wants to break down latency in a remote session can read timing data from the success result message in the Claude Agent SDK for TypeScript. Release 0.3.260 added four optional fields there for this purpose. They were added to the success form of the result specifically. Their names are `first_content_frame_ms`, `first_stream_post_ms`, `first_stream_post_ack_ms` and `first_stream_post_wall_ms`.